**The tool use flow with Claude**

The tool use flow is the pattern by which a developer's program and Claude cooperate to run a function. The Claude Academy course on Claude with Google Cloud's Vertex AI lays it out in five steps:

1. Send the user message to Claude with the tool schema, the JSON description of the function.
2. Receive a multi-block assistant message containing text and tool use.
3. Extract the tool call information and execute the function.
4. Send the tool result back to Claude with the complete message history.
5. Receive the final response from Claude.

Each step requires careful handling of the message structure.